**policy-diff and ambiguous regulations**

The policy-diff skill, part of the regulatory-legal plugin in Anthropic's claude-for-legal GitHub repository, extracts requirements from a regulatory change and compares them with a company's indexed policies. It does not interpret ambiguous regulatory text definitively. The skill's instruction to Claude on this point is: "If the reg could be read two ways, say so and flag for counsel." An unclear provision is therefore meant to be reported as ambiguous instead of being settled inside the diff.